`mcp.allowed_hostnames`, the Model Context Protocol (MCP) allowlist in self-hosted Claude Managed Agents, accepts a private IP address as an entry, and such an entry carries a condition. List the address only if you trust your other allowed MCP servers. Those servers can redirect requests to the listed address.